**Win32 message loop, `InvokeRequired` and `Dispatcher` in Zoom Video SDK apps**

The Win32 message loop, `InvokeRequired` and `Dispatcher` are the three UI threading mechanisms that the Zoom plugin's UI Integration Guide lists for Windows apps built on the Zoom Video SDK. Each belongs to one framework. The message loop serves native C++ Win32 apps, `InvokeRequired` serves C# WinForms apps, and `Dispatcher` serves C# WPF apps.